Nothing crashes in a bicycle repair shop's manual-lookup tool, yet what got uploaded for Claude is the text of a path and none of the gear-adjustment instructions. The PHP code passed the location on disk directly:

```php
$client->files->upload(file: '/manuals/derailleur.txt');
```

The Anthropic PHP SDK treats a plain string given to `file:` as the contents of the file. It does not open the string as a path, so the Files API, Claude Platform's upload feature, received the characters `/manuals/derailleur.txt` and the manual stayed on the server. To send the real file, open it and wrap the handle in a `FileParam`:

```php
use Anthropic\Core\FileParam;

$file = $client->files->upload(
    file: FileParam::fromResource(fopen('/manuals/derailleur.txt', 'r'), contentType: 'text/plain'),
);
```

Leaving the handle unwrapped causes a `TypeError`. These calls use `$client->files` without a beta header, which works from SDK 0.43.0 on.